A company that runs its workloads on AWS and wants invoice text turned into schema-conforming JSON has three routes to Claude where the capability is stable: Amazon Bedrock, Amazon Bedrock (bedrock-runtime) and Claude Platform on AWS. Calling the Claude API directly is a further route with the same stable status. On each of these four, the capability in question, in which a response follows a JSON schema sent with the request, is structured outputs.